# How to keep one RFQ as one inquiry

A request for quotation (RFQ) can be multiplied by mistake in two ways: a package can be split by attachment, or a revision can be logged as new work. The customer-inquiry-intake skill in Anthropic's Claude for Manufacturing plugin gives Claude rules against both.

**Step 1. Check whether the RFQ revises an earlier one.** The skill lists these signals as worth checking:

- the customer's own reference reappearing
- the same part and customer within a short window
- "revised," "updated," or "rev 2" in a filename or subject line

**Step 2. Link a revision to the RFQ it replaces.** When the RFQ is a revision, Claude is to set `supersedes_rfq` instead of creating a duplicate. The skill explains the risk: a revised RFQ that quietly becomes a second inquiry is how a plant ends up quoting the same job twice against different requirements and then sending both quotes.

**Step 3. Keep the attachments together.** An RFQ with several attachments is recorded as one inquiry containing several line items, and never as several inquiries. The customer is asking for those parts together, and the skill says that this is often the whole commercial point. Separate inquiries would lose that information.

Applied to a single case, an email whose subject line contains "rev 2" and which carries several drawings would first be checked against earlier RFQs. If it proves to be a revision, it is linked through `supersedes_rfq`, and its drawings become line items of one inquiry.